# Reading a request log: one stock lookup through the Claude API

This log comes from a hand-written tool loop using `claude-opus-5-6` and a client tool, `check_stock`, that the application runs itself.

**Entry 1, response received** (`stop_reason`: `tool_use`):

```json
[
  { "type": "text", "text": "Let me look up that item." },
  { "type": "tool_use", "id": "toolu_01", "name": "check_stock", "input": { "sku": "A-17" } }
]
```

The content mixes a `text` block with a call. The application reads `name` to choose the function and hands it `input`, an object that conforms to the tool's `input_schema`. It also records `id`, which is unique to this call.

**Entry 2, request sent.** After the earlier messages come two new ones. The first is an `assistant` message whose content is Entry 1's array, unedited and including the sentence. The second follows with nothing in between:

```json
{"role": "user", "content": [{"type": "tool_result", "tool_use_id": "toolu_01", "content": "42 units"}]}
```

Here `tool_use_id` repeats the recorded `id`, which is how the answer is matched to its call. A plain string is enough for `content`, and a tool with no output could drop that field entirely. Had the application logged a message between these two, it would have broken the rule that results immediately follow their calls. The error "tool_use ids were found without tool_result blocks immediately after" is the cue to check result formatting. The request also carries the same `tools` as the first one.

**Entry 3, response received.** The loop checks `stop_reason` again. Each time it reads `tool_use`, Entries 1 and 2 repeat with the new calls.